Typing the same terminal command for every fresh checkout has become tiresome for an engineer who maintains her team's fork of the email-agent demo from the anthropics/claude-agent-sdk-demos repository. She wants the schema update to live in code.

The demo's programmatic option does this in TypeScript. It applies a migration, a SQL file that evolves the email database schema, by opening the SQLite database through `bun:sqlite`, reading the file with `readFileSync` from `fs`, and executing its contents:

```typescript
import { Database } from "bun:sqlite";
import { readFileSync } from "fs";

const db = new Database("database/emails.db");
const migration = readFileSync("database/migrations/add-imap-uid.sql", "utf-8");
db.exec(migration);
console.log("Migration complete!");
```

This example runs `add-imap-uid.sql`, which adds the `imap_uid` column to the `emails` table. The same migration can also be run with the SQLite CLI or with `bun run -e`.